**Q: How should I show a screenshot in my plugin's README without tripping the Claude plugin directory's checks? I was also going to mention its path in backticks.**

Display the bundled image with Markdown image syntax and drop the backticks:

```markdown
![Screenshot of the plugin](screenshot.png)
```

A bundled image or font is one that ships inside the plugin folder, the folder with `.claude-plugin/plugin.json`. Writing the path of such a file in backticks or in a code block holds the plugin for a reviewer. Referring to bundled images or fonts from commands, hooks, or scripts has the same result. This check has no title in the developer portal's validation report, so look for the rule stated in words instead of a named finding.